**Sign-off checklist: agent identity on a Docker Compose stack**

Use this list before the first agent on a self-hosted Claude Managed Agents server sends a signed identity token to a receiver (an MCP server or gateway).

**Access**
- [ ] The reviewer has access. It is requested from the Anthropic account team; members of a Claude Console organization that has it sign in and switch to that organization.

**Key directory**
- [ ] Where the archive includes a `compose` directory, `mv agent-identity compose/agent-identity` has been run.
- [ ] `sudo chown -R root:root agent-identity` has been run in the parent directory of `agent-identity`. Skip this item on rootless Docker or Docker Desktop on macOS.

**`docker-compose.yml`**
- [ ] The `cma-server` service no longer has its `volumes: *server_mounts` line.
- [ ] The `volumes:` block that followed that line is uncommented.
- [ ] Any local edit to `x-server-mounts` also appears in that block, as the service has stopped reading the list.

**Settings file**
- [ ] `mcp.allowed_hostnames` includes the receiver's hostname.
- [ ] The `agent_identity` section has this shape:

```yaml
agent_identity:
  issuer: https://agents.example.com
  key_file: /run/cma-server/agent-identity/signing-key.pem
  direct:
    audiences:
      - audience: https://mcp-gateway.example.com
        urls:
          - https://mcp-gateway.example.com
```

- [ ] Every receiver has its own `audience`, written as an `https://` URL.
- [ ] Each `urls` list holds the URL prefixes of the MCP servers that may receive a token for that audience.

**Apply**
- [ ] `docker compose up -d` was run from the directory of the Compose file, in place of a restart. A later change to only the settings or key files follows the procedure for applying a change to the settings file instead.